**Q: Is there a single switch that starts Claude Code without the ability to run commands, and makes it skip my settings files too?**

Yes. Claude Code 2.1.248 (August 27, 2026) added the `--restricted` flag, and the environment variable `CLAUDE_CODE_RESTRICTED=1` was added as its equivalent.

```bash
claude --restricted
```

As released, the flag did four things. It removed the built-in tools that run commands or code, along with `WebFetch`, unless you named them in `--tools`. It kept the file tools inside the working directory. It refused the `bypassPermissions` permission mode. Finally, it ignored the user, project and local settings files.

Pay attention to the `--tools` exception, because a command-running tool or `WebFetch` that is named there stays available in a restricted session. Run `claude --version` to confirm that you have 2.1.248 or later.